**Comparing the status labels in the clinical-note-extract review table**

Seven labels can appear in the status column of the review table that the clinical-note-extract skill produces for a clinical reviewer. The skill extracts structured fields from clinical notes and is part of the healthcare plugin in Anthropic's anthropics/healthcare GitHub repository. MCP below stands for Model Context Protocol.

| Label | What it signals |
|---|---|
| `✓` | The field is populated. |
| `✓ validated` | A code was confirmed via MCP. |
| `⚠ range` | A numeric value is out of bounds. |
| `⚠ unvalidated` | The field is code-typed, but MCP was unavailable or found no match. |
| `not mentioned`, `unclear`, `redacted` | The value is null, and the label gives the reason. |

The two code-related labels are counterparts. `✓ validated` records a successful confirmation, while `⚠ unvalidated` covers two separate situations under one label: no MCP access, or a lookup without a match.

Null rows also differ from one another in the span column, which holds verbatim text from the note. In the skill's sample table, `smoking_status` is null with status `redacted` and still shows the span "tob: [REDACTED]", which contains the redaction marker. The row for `dlco_percent_predicted` is null with status `not mentioned` and has no span.

Both warning categories come up again beneath the table. The skill tells Claude to add a bullet list of flags there, covering range violations and unvalidated codes along with two further items, conflicts and the long-note caveat.